Not every Claude Sonnet 4.6 workload fits the recommended `medium` setting. Complex reasoning, or any task that puts quality ahead of speed and cost, calls for `high`. A task that needs the absolute highest capability and has no limit on token spending calls for `max`. Chat and non-coding work that arrives in high volume or must come back quickly calls for `low`. These names are levels of effort, the parameter that sets token spending and that the Messages API reads from `output_config.effort`.